Omar owns a specialty coffee business and uses an assistant to manage his store. When he mentions a price change, the assistant makes it live at once. He asks his developer whether the change could wait for a sign-off.

In the `anthropics/commerce-agents` reference, merchant writes are not applied by the model. A change is staged, it is subject to guardrails, and it is applied on the host's mark. The code is in `merchant_agent/changes.py` and `merchant_agent/gates.py`, and the commerce-merchant-operations skill covers it.

Omar's developer can run `/review-commerce-agent` from the commerce-builder Claude Code plugin. Its Writes row looks, on a merchant agent, at who applies a change and how the code knows. The finding "Merchant writes applied by the model" maps to the staged pattern in the conversion table, and the decision record notes the approval surface and `require_host_approval`.